**We moved our agent to a recent Claude Opus model through the Claude API, and it calls our tools less readily than we expected, even on questions where it should. What should we change first?**

Start with the tool descriptions. Recent Opus models reach for tools more conservatively, so what you're seeing fits their behavior. On those models, adding trigger conditions to a tool's `description` gives a measurable lift in the should-call rate, which is how often the tool gets called when a call is warranted.

A trigger condition states the situation in which the tool applies, for example "Call this when the user asks about current prices or recent events". Go through each tool definition, and wherever the description only says what the tool does, add a sentence saying when to call it.